**Messages API request projects: three rules when the customer holds the bucket**

Google Cloud projects that send Messages API requests for an end customer who holds their own key and bucket follow three rules under Enterprise Frontier Safeguards (EFS, beta) on Claude Models on Google Cloud (Google managed):

- The project where the platform saved its own bucket is off limits.
- The projects have no EFS bucket set.
- No other organization uses them for EFS.

The platform asks its Anthropic account team to set these projects up. Breaking the rules might make requests fail, or the end customer's data might never reach their bucket.